CMEK, which stands for customer-managed encryption keys, isn't retroactive on Claude Platform. Data that already existed before key setup, meaning anything written before the customer's key takes effect, continues to be encrypted with Anthropic's key. Backups and snapshots are listed among the items the customer's key covers, because they inherit the key.